**Q: A colleague told me that after Dreaming, a Claude Managed Agent can recall things from conversations it wasn't part of. Is that really what Anthropic's workshop claims?**

A: Yes. The talking point in the "Agents that remember" workshop (Code with Claude 2026) is that the agent "now recalls facts from sessions it never participated in." The workshop's explanation is that Dreaming, a batch job that runs a model over an existing memory store and past session transcripts, consolidated the historical transcripts into the new store that the agent reads from. In the workshop's CLI example, a dream using `claude-opus-4-7` reads three seeded historical sessions and two recent ones, and a later session is created on the output store. The workshop sums up the change as "Goldfish → colleague."